**Why subdirectory instructions still apply after you type the short skill name**

Suppose Claude is working on files in `apps/web/`, that folder has a `deploy` skill in `apps/web/.claude/skills/`, and the repository root has a `deploy` skill too. You type `/deploy`, which runs the root one. The `apps/web/` skill isn't ignored, because Claude Code also gives Claude a list of same-named skills identified by path, along with an instruction to invoke the one whose directory contains the files at hand. The entries in that list are called directory-qualified variants, and `/apps/web:deploy` is an example.